**We've built a support tool on the Zoom Cobrowse SDK, and I assumed 1004 was the code for too many agents joining one session. Is that right?**

No. The zoom-cobrowse-sdk skill, from the partner-built Zoom plugin in anthropics/knowledge-work-plugins, names 1004 `SESSION_COUNT_LIMIT`. The agent limit has its own code, 1013, which is `SESSION_AGENT_COUNT_LIMIT`. Its counterpart for the other role is 1012, `SESSION_CUSTOMER_COUNT_LIMIT`; customer and agent are the two roles in the Cobrowse SDK's architecture. A related code is 1015, `SESSION_DUPLICATE_USER`. The skill lists 1004, 1012, 1013 and 1015 as session errors, and its troubleshooting index puts them, along with 1002, in a group called session limit errors.